Parametric memory, meaning what a model can recall without looking anything up, can undermine an eval meant to test retrieval or tool use in a Claude application. Cases about real, named entities are the ones at risk, because the model may answer them without doing the intended work. If the goal is to learn whether the model can do that work, choose subjects obscure or synthetic enough that recall alone does not produce the answer.